Telling "not sent" apart from "sent as null" is one need that shaped how Anthropic's Java library models Claude API fields. Two more were lazy validation of responses against their expected shape and access to API functionality that is undocumented. The Anthropic Java SDK meets all three by declaring fields as `JsonField<T>` instead of plain `T`.